The price of a project's token dropped overnight, and its community manager wakes to a chat full of worried holders. They want to know who was selling: large holders, experienced traders, or brand-new accounts.

He can investigate with the Nansen plugin for Claude, which follows token flows. The plugin shows who bought or sold a token recently, and how four groups are moving it: Smart Money, whales, exchanges and fresh wallets. That breakdown matches the question his community is asking, since it separates the movement by type of participant. Once signed in with his Nansen account, he asks Claude who has been buying and selling the token lately, and Claude answers with live Nansen onchain data. The plugin's read-only data tools include `token_who_bought_sold` and `token_recent_flows_summary`, and like the other data tools they use Nansen API credits.